A command-line helper for network engineers gives its backup model different settings from the main one. Its author wondered which set governs a follow-up question that skips the main model entirely, and when the streaming output can print the right model name. With server-side fallback (a Claude API beta under `server-side-fallback-2026-07-01`), that skip is called sticky routing: after a fallback model answers a refused request, later requests in the conversation that set `fallbacks` go straight to it, on a best-effort basis.

On those turns, the settings come from that model's own entry in `fallbacks`, so that entry is the place to adjust them. For streams, the choice is made before the stream opens. The `message_start` event therefore already names the fallback model, and no `fallback` block follows. The helper can print the name from that first event.